Priya writes the backend for a bicycle shop's app and wants a chat assistant whose replies stream to customers while her own server stays in charge. In Anthropic's commerce-agents repository, the Messages API path fits this. It is the reference loop, and the example verticals are host applications built around it.

She builds a `ShoppingAgent` from her backend, the skills directory and a config, then iterates over the events of each turn:

```python
from pathlib import Path

from shopping_agent import ShoppingAgentConfig
from shopping_agent_runtime import ShoppingAgent

agent = ShoppingAgent(backend=your_backend, skills_dir=Path("shopping-agent/skills"),
                      config=ShoppingAgentConfig(brand_name="Your Store"))
async for event in agent.stream_turn(messages, session, state):
    ...
```

`ShoppingAgentConfig` comes from `shopping_agent`, and `ShoppingAgent` comes from `shopping_agent_runtime`. If Priya models her server on the example hosts, she will find that they take the session id in an `X-Session-Id` header.